The browser said the sign-in succeeded, yet a developer of a wine-pairing kiosk sees no change in how her `ant` commands behave. She logs in twice more with the same result. Her shell startup file still exports a token from a tutorial she followed last year.

This is the number one auth trap in Anthropic's `ant` CLI. An exported `ANTHROPIC_API_KEY` or `ANTHROPIC_AUTH_TOKEN` ranks above login profiles, the saved logins that `ant auth login` stores. Before `ant` 2.17.0, either variable overrides every profile. From 2.17.0 there is a single exception: a profile passed with the `--profile` flag.

More logins won't help while the variable is exported. She can unset it, or strip both variables for one command:

```sh
env -u ANTHROPIC_API_KEY -u ANTHROPIC_AUTH_TOKEN ant models list
```

On 2.17.0 or later, `ant --profile <name> models list` also uses the profile.